A beekeeping advisor on the Claude API runs Claude Opus 5 with thinking and a tool that reads hive-scale weights. Its database layer saves only text and tool calls, so the history sent with each weight reading contains none of Claude's reasoning. No request has failed, and the developer takes that as proof that the design is sound.

A successful response proves nothing here. When code drops all the thinking blocks from the assistant message, Claude loses that reasoning, even when the API returns no error. Thinking blocks are the parts of a response that hold the reasoning that led to the call.

The fix is to store the assistant message whole and send it unchanged ahead of the tool result, with every `thinking` and `redacted_thinking` block in its original order. Claude then continues from its earlier reasoning.